A bootcamp student has cloned a sample research-assistant app and opened two terminals, expecting to start a front-end server in one and a back-end server in the other. Only one is needed.

The Chat SDK × Claude Managed Agents quickstart (`managed-agents/chat-sdk` in anthropics/claude-quickstarts) has a local Node host in `src/main.ts`. That single process serves both the chat page and the API core, the `/api` routes defined in `src/app.ts`. Because of this, the chat UI comes from the same port as the API.

With Node 22.9 or later, Anthropic auth, and the agent provisioned, the student runs:

```bash
npm run dev
```

and opens `http://localhost:3000`. The `PORT` variable changes the port (default `3000`), and `HOST` sets the bind address (default `127.0.0.1`). `npm run dev` restarts on change, while `npm start` runs the server once with no watcher.